**Is there a way to get Claude to look at my Meta ads?**

Yes. Motion Creative Analytics is a plugin listed in the Claude marketplace, and it connects Claude to your Meta ad data. Its listing sums up the purpose in one line: "Analyze your Meta ad creative & competitor ad libraries." So it covers two kinds of material. One is your own ad creative, meaning the ads you run on Meta. The other is the ad libraries of competitors. The marketplace page for Motion Creative Analytics has an "Add to Claude" link.